**Q: I just came across the initiating-coverage skill in Anthropic's financial-services repo. What is its second task supposed to do?**

Task 2 is called Financial Modeling. It belongs to the initiating-coverage skill, which ships in the equity-research vertical plugin of Anthropic's anthropics/financial-services GitHub repository. The task has two jobs for Claude: extract the company's historical financials, then build a comprehensive Excel financial model that includes projections and scenarios. The historical extraction comes first and serves as the foundation for the projection model. The repository's README describes its agents' output, models included, as draft analyst work product staged for review and sign-off by a qualified professional, and it states that nothing in the repository is investment, legal, tax or accounting advice.